If you bypass the SDK and poll Claude Managed Agents events over raw HTTP in Python, a hard deadline must be enforced by the loop itself, because `requests` and `httpx` timeouts reset with each byte received. Decide how long a single request may take, then break or cancel once it goes over. A watchdog thread can do this, or you can wrap your own async `httpx` request, called `poll_once()` here:

```python
started = time.monotonic()
page = await asyncio.wait_for(poll_once(), 30)
elapsed = time.monotonic() - started
```

The clock to track at the loop level is `time.monotonic()`.